**I grepped for `[runner:fatal]` and found nothing**

*I thought every startup failure of a Claude Code self-hosted runner logs `[runner:fatal]`. Mine exits immediately and that string isn't in the output.*

That marker covers most causes, but not all. When a Claude Code self-hosted runner can't start, it prints a line saying why and then exits. For most causes the line contains `[runner:fatal]`. For some, the line begins with `error:` instead, including when the runner:

* can't parse its flags
* can't read the environment secret
* can't create or write to the base directory

In those cases the next line points to `--help`. Search for both forms, and look for `error:` in the terminal or container logs, because it's printed before the log file opens. Self-hosted environments are in public beta on Team and Enterprise plans.